Pasted text that contains invisible characters can go into the Claude Code VS Code extension with those characters removed. The extension reports this with a message like `Removed 3 invisible characters from the pasted text`, where the number varies. Sending is a different case. If your text returns to the prompt box in cleaned form and the message didn't go out, the accompanying notice is the one about removed invisible characters at send time.